**My design system made it over from standalone Claude Design, but its pages are just showing code. Did the move break it?**

It isn't broken. A design system moved from standalone Claude Design (claude.ai/design) keeps its files as they were, and Claude can use it right away. What changes is the display: its page in Claude shows only the overview and the files, and pages inside the design system appear as code instead of running. Editors also see "Finish setting up," which asks Claude to reorganize the files so sections can be previewed and edited. That step can't be undone, so download a copy from the standalone version first.